Ingrid maintains Model Context Protocol (MCP) servers in several ecosystems for a consultancy. While listing one of them publicly, she gets this message from `mcp-publisher publish`: "Registry validation failed for package".

The MCP Registry, currently in preview, expects each package to contain an ownership-verification marker. The fix is to make sure the package includes the marker required for its package type, and that marker is not the same everywhere:

- npm: the `mcpName` property in `package.json`.
- PyPI and NuGet: an `mcp-name: <server-name>` line, or HTML comment, in the package README.
- Other types, such as OCI and MCPB: the verification mechanism defined for that package type.

Ingrid should identify which type the failing package is and check for that type's marker. The overall publishing flow is identical across package types; the ownership-verification step is what differs.